Claude powers the conversational core of Grab's Merchant AI Assistant, according to Anthropic's case study. It processes merchant-specific data and turns it into personalized recommendations tailored to each business. The Assistant works like a dedicated business consultant available around the clock. It operates across Grab's 8 regional markets and handles multiple regional languages while, the case study says, maintaining consistent quality.